**Q: A thread in my Managed Agents session went idle. How do I find out why?**

Read `stop_reason` on the `session.thread_status_idle` event (beta API). It has the same five kinds as the session-level `session.status_idle` event:

- `end_turn`: the agent finished its turn naturally.
- `requires_action`: it is waiting on blocking input such as a tool confirmation.
- `retries_exhausted`: repeated errors used up the retry budget, or an error escalated to exhausted.
- `budget_reached`: the session's tracked list cost hit its budget, or usage includes a model with no list price.
- `refusal`: the model's response was refused.

The event also has `stop_details`, structured refusal information about why the thread stopped. It is `null` when there is nothing more to report.